Of the 60 tools in a moving company's booking assistant, four handle most conversations: quoting, checking truck availability, booking and rescheduling. The developer wants those four ready immediately, the rest hidden until needed, and the tool definitions cached between requests.

With Claude Platform's tool search tool, a definition marked `defer_loading: true` loads only after Claude finds it by searching. The recommendation is to keep the 3–5 most frequently used tools non-deferred, so these four go without the flag:

```json
[
  { "type": "tool_search_tool_regex_20251119", "name": "tool_search_tool_regex" },
  { "name": "get_quote", "description": "Price a move", "input_schema": { "type": "object" } },
  { "name": "book_piano_crew", "description": "Reserve piano movers", "input_schema": { "type": "object" }, "defer_loading": true }
]
```

Prompt caching uses `cache_control` to mark a cache breakpoint, and that marker belongs on a non-deferred tool such as `get_quote`. Adding it to `book_piano_crew` would fail: the API returns a 400 error for any tool that has both `cache_control` and `defer_loading: true`.